**Digests match, diff is empty, yet the Claude API returned a 400 on replayed thinking with no pattern. What am I missing?**

Under those conditions, nothing in your code. Preserved thinking checks that the conversation before a replayed `thinking` block is unchanged, and the diagnosis normally names a pattern when your harness edited something. A dropped block or a 400 that carries no pattern, on a request pair where nothing you sent differs, is not a harness bug.

Confirm both pieces of evidence first: the diff of the two requests shows no change, and their digests match. With those established, take the request id and report it to Anthropic.